How long is too long to say nothing, and how many times is it worth asking? A brewery's batch-log agent needs both numbers, along with rules for resetting them.

Anthropic's Python example on the Claude API (`claude-opus-5-6`, betas `thinking-display-updates-2026-08-18` and `mid-conversation-system-clear-at-2026-08-21`) offers values to start from: a reminder after 5 silent steps, and at most 3 reminders while Claude stays quiet. `spoke` is true when a step showed text or a progress update.

```python
QUIET_LIMIT = 5
MAX_REMINDERS = 3

if spoke:
    quiet_steps = reminders = 0
else:
    quiet_steps += 1
if quiet_steps >= QUIET_LIMIT and reminders < MAX_REMINDERS:
    messages.append(
        {"role": "system", "content": REMINDER, "clear_at": "next_user_message"}
    )
    quiet_steps = 0
    reminders += 1
```

The reminder is a turn-scoped system message, in force until the next user message. Sending one restarts the silence count and uses up one of the three. Any step in which Claude speaks zeroes both counters.